**Q: Does the advisor model know about the token cap I set on it?**

It does. When the advisor tool definition in a Messages API request (beta, type `advisor_20260301`) includes `max_tokens`, the server tells the advisor, the stronger model your executor consults, how many tokens remain in its budget. The advisor shapes its response to fit, so the cap is more than a cutoff applied to a long answer.

Truncation is still possible, and it depends on how tight the cap is. On Anthropic's hard reasoning benchmark (n = 40 per configuration), about 0% of calls were truncated at 2048, and about 10% were truncated at 1024, the minimum allowed value. A call that does hit the cap carries `stop_reason: "max_tokens"` in its result block.